# Help desk reply: Code tab features in our third-party Claude Desktop deployment

You asked why a friend's Code tab at another company got its new look before yours, and what you can use now.

The redesign first shipped in Claude Desktop v2.42304.0 (2026-10-15), with its parts marked as not yet in third-party (3P) deployments such as ours. The pull request controls that you noticed are one example. That release took them out of the bar above the message box and placed them in the Changes card of the session rail, the panel of cards to the right of the conversation. Every open pull request got a menu with Auto-fix, Merge when ready and auto-archive options.

Version 3.1623.0 (2026-10-20) delivered the new Code tab to 3P deployments. It included the session rail, the New session page with saved environments, grouping of the sidebar by environment, and the pickers under the message box. For us, a saved environment is a folder or an SSH host.

Some of what your friend has stayed unavailable to 3P deployments in that release: Remote Control, voice input, Anthropic-hosted cloud environments and worktrees for extra folders.

You also asked about the extra entry beneath your session in the sidebar. It is a nested session, which v3.1623.0 added to local and SSH sessions in 3P deployments. Claude started a task in that separate session, and it will report back to your original one. Each nested session makes requests of its own to our inference provider.